**Questions and Answers About Hookify**

Hookify is a Claude marketplace plugin for creating hooks that prevent unwanted behaviors. The answers below cover its publisher label, its rule format and its timing.

**What does the Verified label on Hookify mean?**
Verified is a developer tier in the Claude marketplace. A plugin in this tier comes from a developer whose identity has been verified by Anthropic, and Hookify carries the label.

**Can Hookify learn from corrections I have already made?**
Yes. Running `/hookify` with no arguments makes the plugin analyze the recent conversation. It then auto-generates rules from the behaviors that you corrected.

**What format do the rules use?**
Rules are markdown files, and their settings are written in YAML frontmatter, the YAML block at the start of the file.

**Which events can a rule match?**
Four event types are supported: bash commands, file edits, user prompts and session stops. Matching across them uses regex patterns, meaning regular expressions.

**At what points do the plugin's hooks run?**
Hookify includes four hooks, each tied to a different moment. PreToolUse runs before a tool call and PostToolUse runs after one. UserPromptSubmit runs when a prompt is submitted, and Stop runs when Claude finishes responding.

**Is a restart needed after a rule changes?**
No. A change to a Hookify rule takes effect immediately, without restarting Claude.